A product launch has wrapped up at a consumer electronics company, and the workspace administrator wants to clear out the temporary access package she built for it. Her worry is that the launch staff will lose tools they need for everyday work.

In a Claude Enterprise organization, she clicks the menu button on the custom role in Organization settings > Roles and selects "Delete role." Deleting a role removes its permissions from all groups it was assigned to. Members of those groups lose the permissions that the role granted, unless another role in their chain also grants them.

Suppose the launch role granted Cowork and web search. A designer whose other role also grants web search keeps web search and loses Cowork. A designer with no other role granting either loses both, so she compares what the remaining roles grant before deleting.